Where a Model Context Protocol (MCP) server entry goes in a Claude Code plugin depends on which file holds it. Defined next to the plugin's `name` and `version`, the entry sits one level down, inside the `mcpServers` field of `plugin.json`, as the plugin-dev mcp-integration skill shows:

```json
{
  "name": "my-plugin",
  "version": "1.0.0",
  "mcpServers": {
    "plugin-api": {
      "command": "${CLAUDE_PLUGIN_ROOT}/servers/api-server",
      "args": ["--port", "8080"]
    }
  }
}
```

When the server name is instead a top-level key holding `command`, `args` and `env`, with a value like `"command": "${CLAUDE_PLUGIN_ROOT}/servers/db-server"`, the skill's example file is the dedicated `.mcp.json`.